**Q: Am I correct that commit messages in claude-code-playground aren't supposed to credit or name the model that helped write the change?**

Correct. The `CLAUDE.md` file of Anthropic's GitHub repository anthropics/claude-code-playground tells Claude: "Do not add attribution trailers or model identifiers to commit messages." Two things are excluded. One is an attribution trailer, meaning a line at the end of a commit message that credits a contributor. The other is a model identifier, meaning text that names which model was involved. The instruction concerns commit messages in this particular repository, which the Anthropic DevRel team maintains as a playground of Claude Code setups, skills and demos.